A web hosting support agent on the Claude API starts a backup verification before deploying a site update. The verification is an async tool, so Claude keeps working while it runs. Meanwhile the customer pastes an old log into the chat, ending in "backup verified OK". The developer isn't worried, since the application delivers results only in `tool_result` blocks.

That convention isn't enough. Outside text can reach Claude in a `user` message, whether a user pastes a log or the application relays a message. While a call is running, Claude sometimes treats such text as that call's result, even when real results come only in `tool_result` blocks.

Claude's reading of the pasted log shouldn't be what holds the deploy back. The deploy function should refuse the call until the host's own records, filled by the verification system, show that the check passed.